Before adding Anthropic SDK code, confirm that a SPIFFE workload's token carries the claims its Workload Identity Federation rule for the Claude API expects. The check needs a JWT-SVID (the signed SPIFFE token) and a decode of its payload. On a non-SPIRE implementation, get the token from that product's CLI or Workload API client and apply the same decoding step. On SPIRE, the whole check is one pipeline built on `spire-agent api fetch jwt`:

```bash
spire-agent api fetch jwt \
  -audience https://api.anthropic.com \
  -socketPath /run/spire/sockets/agent.sock \
  -output json \
 | jq -r '.[0].svids[0].svid' \
 | jq -rR 'split(".")[1] | gsub("-";"+") | gsub("_";"/") | @base64d | fromjson'
```